**Statuses 413 and 400 for body, document and media problems**

An HTTP 413 with an endpoint-specific code from the Claude API's beta token counting endpoint (`POST /v1/messages/count_tokens`) carries `request_body_too_large_after_decoding`. Other codes about the request body or its contents use 400. Two concern encoding, `request_body_encoding_unsupported` and `request_body_encoding_invalid`; two concern limits, `document_text_limit_exceeded` and `request_json_values_limit_exceeded`; and one concerns media, `media_processing_failed`. The code itself is found at `error.details.error_code`.